"Make the site lighter" was the instruction Ingrid got from her team lead, and she passed roughly the same words to Claude Code. Now neither she nor her lead can say whether the job is finished, because nobody defined how light is light enough.

When the goal of a Claude Code prompt is performance or coverage, the prompt should state a measurable target: the metric and the threshold. That makes completion unambiguous. Ingrid picks bundle size as the metric and 200KB as the threshold:

```text
get the bundle size under 200KB and show me what you removed
```

Either the bundle is under 200KB or it is not, and the second half of the prompt asks Claude for an account of what was taken out. A test coverage goal follows the same form, such as adding tests until each of the lowest-covered files is above 80%.